A translator in a small publishing house spends her day switching between languages, and she would rather talk through her ideas aloud than type them. She wants to know whether the AI assistant she uses has started listening in more of the languages she works in.

Anthropic answered this in the Claude changelog on December 17, 2026, in an entry titled "More voice and dictation languages." It announced that two features now work in more languages. Voice mode is how a person talks with Claude, and dictation is how a person speaks prompts instead of typing them. The stated purpose is that people can talk with Claude or speak their prompts in more of the languages they use. The entry is labeled Beta, and the wider language support came in beta on all plans, so the translator's plan does not decide whether she can try it.